**An onboarding checklist with one step too many**

A team lead at a ticketing company is writing setup instructions for new hires. She has collected prompt snippets recommended for Claude Opus 5.6, including ones that request a plan before tool calls and keep research narrow, and has drafted a step telling everyone to paste them into Claude Code.

That step can be deleted. Claude Code builds its own requests and prompts, so the Claude Opus 5.6 snippets don't need to be added to it. They are meant for applications that call the Claude API directly, where the developer writes the system prompt and the request.

At her company, that describes the seat-recommendation service, which sends its own API requests to Claude Opus 5.6. The snippets are candidates for that service's prompts, added only where the matching behavior actually appears.